Two similar-looking options turn up while a developer scripts grant-application outlines for a community theater. Both mention a workspace, and the shorter one is tempting to type.

For `ant` CLI calls to Claude Models on Google Cloud (Anthropic managed), only the longer one is right. Select the workspace with the `--google-cloud-workspace-id` flag or its environment variable:

```bash
unset ANTHROPIC_WORKSPACE_ID
export ANTHROPIC_GOOGLE_CLOUD_WORKSPACE_ID=my-workspace-id
```

Replace `my-workspace-id` with the real ID. On this offering the workspace ID belongs in the request URL, in the `workspaces/{workspace}` segment of the base URL.

The shorter pair, `--workspace-id` and `ANTHROPIC_WORKSPACE_ID`, must stay unset. The CLI still sends that value as an `anthropic-workspace-id` header, and requests to Claude Models on Google Cloud (Anthropic managed) must not carry that header. Setting both pairs doesn't solve the problem, since the header is still sent.